**Q: My TypeScript Agent SDK app runs each task in a worktree, but I want project config to come from our trusted main checkout. Possible?**

Yes, with `projectConfigRoot`, which requires Claude Code v2.1.275 or later. Set it to the absolute path of the trusted checkout that `cwd` is a worktree of. Claude Code then reads project settings, `.mcp.json`, and the project's `.claude/` commands, agents, skills, workflows, routines, and output styles from that directory instead of `cwd`. It also sets `CLAUDE_PROJECT_DIR` to that path.

```typescript
options: {
  cwd: "/path/to/worktree",
  projectConfigRoot: "/path/to/trusted-checkout",
}
```

Two things don't move: `CLAUDE.md` files and `.claude/rules/` still load from `cwd`. The option defaults to `undefined`.